**Code review: an agent definition ported from a Claude API request**

A pull request moves a Claude Managed Agents setup into the beta Anthropic Terraform provider. The author copied the permission policy from an API body as `{"type": "auto"}` and supplied a secret through an ordinary variable.

**Comment 1: shapes.** The provider doesn't mirror API request bodies. A typed object becomes a map keyed by its type, so the policy is `{ auto = {} }`, and toolset `configs` entries use the tool name as their key. The corrected agent:

```hcl
resource "anthropic_beta_agent" "assistant" {
  name  = "Coding Assistant"
  model = { id = "claude-opus-5-6" }
  tools = [{
    agent_toolset_20260401 = {
      default_config = { permission_policy = { auto = {} } }
      configs = [
        { web_fetch = { enabled = false } },
        { web_search = { enabled = false } },
      ]
    }
  }]
}
```

**Comment 2: approvals.** With `auto` in place, the client has to handle a paused tool call, which may wait for it to approve or deny.

**Comment 3: networking.** The draft added `allow_package_managers` to the environment, but nothing in this job installs packages. Return to the minimal form, and treat `allowed_hosts` and `allow_mcp_servers` the same way, adding them only on need:

```hcl
resource "anthropic_beta_environment" "dev" {
  name   = "my-dev-env"
  config = { cloud = { networking = { limited = {} } } }
}
```

**Comment 4: the secret.** Declare its variable with `ephemeral = true` and pass it to the resource's write-only argument, recognizable by the `_wo` suffix. Set the matching `_wo_version` as well, and change that version whenever a new value should be sent. Write-only secrets need Terraform 1.11 or later.